**Q: I keep seeing things like "ref_7" in browser tool calls on the Claude API beta. Where do these come from, and how long are they good for?**

That string is an element reference, returned by a prior `read_page` or `find` result to identify an element on the page. Actions in the beta browser toolset point at the element through a `BetaBrowserRefTarget`, an object with `type: "ref"` and a `ref` string:

```json
{ "type": "ref", "ref": "ref_7" }
```

Two limits apply. A reference is scoped to the tab that produced it, so it doesn't carry over to another tab. It also becomes stale after navigation or a major re-render. References come from `read_page` and `find`, so those actions are where new ones are obtained.